Sentiment scoring on news and on X posts, plus a view of the macro economic calendar, can be brought into Claude alongside crypto market data. These capabilities come from the read-only OKX connector that the Claude marketplace lists as OKX-Global-ATK-Simple, a plugin users can add to Claude.